**`permissions` and `hooks` in inline `settings`**

`permissions`, within the inline `settings` JSON of the Claude Code Base Action, holds an `allow` list and a `deny` list of tool names; the README's example allows `Bash` and `Read` and denies `WebFetch`. `hooks` can define a `PreToolUse` entry, which has a `matcher` such as `"Bash"` and its own `hooks` array whose items have `"type": "command"` and a `command` to run.

```yaml
settings: |
  {
    "permissions": {
      "allow": ["Bash", "Read"],
      "deny": ["WebFetch"]
    },
    "hooks": {
      "PreToolUse": [{
        "matcher": "Bash",
        "hooks": [{
          "type": "command",
          "command": "echo Running bash command..."
        }]
      }]
    }
  }
```